**Adaptive thinking on the Claude API: can I measure thinking tokens on one test call and treat that as my per-request constant?**

A single measurement won't hold for other requests. With adaptive thinking, Claude determines its thinking allocation dynamically, so the number of thinking tokens changes from one request to the next. Your test call tells you what that one request used and nothing fixed about the following one. The variation matters because thinking tokens are billed as output tokens, come out of `max_tokens`, and count toward rate limits and the context window. Read the `usage` field, which every response includes, across many requests instead of hard-coding one figure.